**Q: I never configured a token for mcpdo, yet commands from all my terminals reach the same daemon. How are they authenticating?**

You are in shared mode, the default for the MCP Inspector v2 mcpdo tool. Whichever `mcpdo` command starts the background daemon, `mcpdod`, generates a random 256-bit token and hands it over through the daemon's environment. The daemon then publishes the token to a file named `mcpdod.token`, with mode `0600`, in the daemon directory (by default `~/.mcp-inspector`). Every later `mcpdo` command that you run as the same user can read that file and present the token.

The trust boundary is therefore the filesystem permissions on `mcpdod.token`. That is the same same-user boundary that the Unix socket has.